Clinical study documentation went from 10 weeks to 10 minutes at a large life sciences company in Europe, and Anthropic's enterprise page put the label 1000x on that result. Working in a highly regulated industry, the company said its conversations with Anthropic guided how it could securely use Claude for planning, strategic tasks and code generation. The product listed for this customer is Claude Code.